Marcus runs a small catering business and opens a Cowork session saying only, "I want something that helps with event quotes." He expects Claude to start building right away.

Under the create-cowork-plugin skill from Anthropic's knowledge-work-plugins repository, Claude first runs Phase 1, Discovery, whose goal is to understand what the user wants to build and why. Claude asks what the plugin should do and what problem it solves, who will use it and in what context, whether it integrates with external tools or services, and whether a similar plugin or workflow can serve as a reference. Questions that the opening request already answers are skipped. Claude then summarizes its understanding and confirms it with Marcus before moving on. The phase's output is a clear statement of the plugin's purpose and scope.